An in-house lawyer has a finished witness outline, and the damages expert asks for a copy. Forwarding it would take seconds, but she pauses over whether she should.

Outlines from the `/deposition-prep` skill, part of the litigation-legal plugin in Anthropic's claude-for-legal repository, end with a notice headed "Privileged / work-product material." It says the outline is built from case materials and work product and inherits their protection status.

The notice gives three instructions: keep the outline in the privileged-materials folder, mark it appropriately, and make any distribution decision deliberately. It names co-counsel, the client and experts as recipients that call for such a decision. Its reason is that "distribution outside the privilege circle can waive protection." The notice does not rule out sharing with the expert. It requires the lawyer to weigh the waiver risk and decide on purpose.